**How far the Bedrock retention setting extends**

Amazon Bedrock's data retention setting is applied by AWS account and region: in every region where you set it, it covers the entire account. A project may additionally have a setting of its own. The setting is not tied to the model that prompted it. If it was switched on to use Claude Fable, prompts and responses for Claude Opus 5.6 are retained under it too, unless Anthropic or AWS has confirmed the account for zero data retention with Opus 5.6.